eSentire, a cybersecurity company, compressed expert threat analysis from 5 hours to 7 minutes, according to Anthropic's December 9, 2025 article "How enterprises are building AI agents in 2026." Anthropic also reported how closely the results matched human judgment: eSentire's AI-driven analysis aligned with the company's senior security experts 95% of the time.